A paralegal preparing a reply to a customer's data request sees a list of reasons for holding records back and wonders whether she can paste them straight into the letter.

She can't yet, and the list itself says so. In the dsar-response skill of Anthropic's privacy-legal plugin (claude-for-legal repository), every exemption proposed for a Data Subject Access Request (DSAR) carries this explicit note: "proposed — requires attorney review before asserting. Regulators scrutinize blanket exemption claims, so the attorney narrows this list; the skill does not." An exemption is a legal ground for not producing or deleting an item. The skill has Claude propose those with a good-faith basis and flag the uncertain ones, which leaves a list that may be broader than the final one. The paralegal's step is to take it to the attorney, who narrows it before the response goes out.